To keep Claude from seeing or calling a connector or one of its tools for members of a Claude Enterprise custom role, hide it with the level named "Blocked." At the other end, a role can make a connector's tools available and let members opt out of per-call confirmation in their personal approval settings. That level is "Always allow." Both are chosen on the role editor's Connectors tab and apply to members whose role is "Custom."